**Q: I'm new to running Claude Code on Microsoft Foundry. Which model does it use if I don't choose one, and do I have to set anything up?**

Claude Code 2.1.332 (November 25, 2026) changed the default model on Microsoft Foundry to Sonnet 5.5. You have two ways to match that change. The first is to deploy `claude-sonnet-5-5` in Foundry. The second, for when you don't deploy it, is to set the `ANTHROPIC_DEFAULT_SONNET_MODEL` environment variable to a model that you have deployed:

```
export ANTHROPIC_DEFAULT_SONNET_MODEL=<a-model-you-have-deployed>
```

Replace the placeholder with one of your own deployed models.